A curriculum tool has an agent write lesson plans that are then scored against a teacher's criteria. The developer wants a live panel showing the reviewer's thoughts as it scores, plus reassurance that nothing has frozen.

Claude Managed Agents (beta) provides the reassurance but not the thoughts. In a session with an outcome, a separate grader checks each iteration against the rubric. While it runs, the session event stream carries `span.outcome_evaluation_ongoing`, a heartbeat event with the `outcome_id`. The grader's reasoning is opaque: the heartbeat shows that the grader is working, not what it is thinking.

A "still grading" indicator driven by these heartbeats is the right design for the panel. For text to show the teacher, the tool can wait for `span.outcome_evaluation_end`, which arrives when the grader finishes the iteration and includes `result` and `explanation`.